Moving a hotel-concierge chatbot to a different cloud is on the roadmap, and the lead developer wants a shortlist of places where the same company keeps handling the requests as today. The bot currently calls `api.anthropic.com`. A colleague's rule of thumb, "if it is on a cloud vendor, the vendor handles the data", turns out to be unreliable.

Anthropic is the data processor on four platforms:

- the Claude API (`api.anthropic.com`)
- Claude Platform on AWS
- Claude Models on Google Cloud (Anthropic managed)
- Claude in Microsoft Foundry

Anthropic's API and data retention documentation covers these four. The cloud's name alone does not decide the matter: on Amazon Bedrock and on Claude Models on Google Cloud (Google managed), the cloud provider is the data processor. The developer's shortlist therefore uses full offering names, such as "Claude Platform on AWS" instead of just "AWS".